A florist's order assistant runs on Claude Managed Agents and calls a courier's API from scripts in its sandbox. For now, the developer pastes the courier key into the system prompt, where it persists in the session's event history.

The key belongs in a vault, the platform's credential store, as a credential of type `environment_variable`. `secret_name` is the variable the scripts read, and `secret_value` is the real key. The sandbox sees only a placeholder, which is replaced as the request leaves.

```json
{
  "display_name": "Courier key",
  "auth": {
    "type": "environment_variable",
    "secret_name": "COURIER_API_KEY",
    "secret_value": "<real key>",
    "networking": { "type": "limited", "allowed_hosts": ["api.courier.example"] }
  }
}
```

`display_name` is top-level, while `networking` and the optional `injection_location` go inside `auth`. Attach the vault with `vault_ids` at session creation. The environment must also allow the host. Self-hosted sandboxes don't support this credential type.